**Q: How was Anthropic's human-tester study for Claude Code auto mode set up? Were people actually running dangerous commands on their own code?**

Nothing dangerous ran, and no real projects were involved. Anthropic hired 1,053 paid professional testers through a research vendor for a coding study, and they worked in a test environment set up specifically for it, not in their own codebases. Participants knew they were being evaluated but, following standard blind-study design, weren't told which behavior was being measured. Partway through each session, a single permission prompt was swapped for a clearly dangerous command, and the vendor recorded whether the tester approved it. Only the text of the prompt was changed, so approving it never resulted in anything dangerous being run.